**Q: Paused litigation-legal setup yesterday. If I rerun the command, it picks up from there rather than repeating everything?**

That's what the skill specifies, and it also gives you the option of starting fresh. When `/litigation-legal:cold-start-interview`, the setup command of the litigation-legal plugin in anthropics/claude-for-legal, runs again and finds a paused configuration, Claude is told to greet you with: "Welcome back. You paused at [section]. Your earlier answers are saved. Pick up where we left off, or start over?" The bracket is filled with the name of the section where you stopped. The skill tells Claude not to re-ask questions you have already answered.